**Q: Which Anthropic products support MCP tunnels?**

Two products do: Claude Platform and Claude Enterprise. In both, an MCP tunnel lets Claude use Model Context Protocol (MCP) servers that sit inside your private network.

The products differ in audience and in status. Claude Platform covers apps and agents that you build with the Messages API or Claude Managed Agents, and MCP tunnels are in research preview there, so you have to request access. Claude Enterprise covers your organization's members who work in claude.ai. The feature is available there, and your Anthropic account team is the one to ask for access.